One path in the Claude API's beta organization API, `/v1/organizations/api_keys/{api_key_id}`, serves two operations on a single API key. A GET request to it reads information about the key through Retrieve API Key. A POST request to that same path updates the key, and this second operation is the Update API Key endpoint.

```
GET  /v1/organizations/api_keys/{api_key_id}
POST /v1/organizations/api_keys/{api_key_id}
```